**First time touching the Compliance API. What headers and parameters do I send to see desktop sessions from July 2026 onward?**

Send a GET request to the local session list, which covers sessions on users' machines in Claude Enterprise organizations. This cURL command does it:

```bash
curl --fail-with-body -sS -G \
  "https://api.anthropic.com/v1/compliance/apps/sessions/local" \
  -H "x-api-key: $ANTHROPIC_COMPLIANCE_ACCESS_KEY" \
  -H "anthropic-version: 2026-10-21" \
  --data-urlencode "created_at.gte=2026-07-01T00:00:00Z" \
  --data-urlencode "limit=100"
```

The `x-api-key` header carries a Compliance Access Key with the `read:compliance_user_data` scope, and an Admin API key would return 403 Forbidden. `created_at.gte` sets the earliest creation time as an RFC 3339 timestamp with a UTC offset. `limit=100` caps this response at 100 sessions. The reply contains metadata only, newest first.